Tomasz writes custom agents for his team's Claude Code setup. One reviewer agent is called only now and then, and he wants its prompt cache to last longer than that of his quick helper agents, without a single value applying to all of them.

Agent frontmatter, the block of settings at the top of an agent definition, gained a field for this in Claude Code 2.1.248 (August 27, 2026). `experimental.cacheTtl` sets a prompt cache TTL (time to live) for that one agent and accepts two values, `"5m"` or `"1h"`. Tomasz would give the reviewer `"1h"` and the helpers `"5m"`.

One condition matters: the per-agent value is used when no subagent TTL setting is configured. If his environment already has such a setting, `experimental.cacheTtl` does not take effect.